An investigations supervisor asks a colleague what he will actually receive once the billing screen finishes: one report, a spreadsheet, or a file for each doctor flagged. He wants to know what to hand to each investigator.

With the fraud-detection skill in Anthropic's anthropics/healthcare repository, he gets all three. The skill screens Medicare or Medicaid claims, and its renderers write three kinds of files into the run directory, `$FRAUD_OUT_DIR`. `render-packet.js` writes `provider-packet-<npi>.html`, one per provider, where `<npi>` is the provider's NPI identifier. `render-dashboard.js` writes the dashboard, `index.html`. `render-xlsx.js` writes the spreadsheet, `referrals.xlsx`.

Each invocation gets its own minute-stamped run directory, so earlier runs stay side by side. The skill only writes these files for review; the payer's investigation workflow decides what to do with them.